**Q: I've set up plenty of plant data integrations. Which part of the Claude for Manufacturing config should I be most careful with?**

The plugin's config profile, the setup file its skills read at run time, names one part outright. It calls the `### Source clocks` table "The highest-risk configuration in the plugin." The table holds one row per data source, following `time-config.md`, and has five columns: Source, Timezone, Zone-aware, Observed skew and Checked.

```markdown
### Source clocks

| Source | Timezone | Zone-aware | Observed skew | Checked |
|---|---|---|---|---|
| NetSuite | America/New_York | yes | none | 2026-09-08 |
| MES production export | America/New_York | no, naive | +1h vs NetSuite | 2026-09-08 |
| Historian export | UTC | yes, +00:00 | none | 2026-09-08 |
```

In this example the MES production export has naive times and was observed at +1h versus NetSuite.